Claude Managed Agents (beta) sessions are stateful resources. A session, meaning a running agent instance, keeps its filesystem and conversation history across multiple interactions, and its transcript persists until you delete it. Managed Agents is not eligible for Zero Data Retention (ZDR). The exception is self-hosted Managed Agents under Legacy ZDR, where self-hosted means that the whole service runs on your own infrastructure.